**Does a workspace on Claude Platform on AWS have a separate AWS identifier for IAM, or can I reuse the one from my request header?**

Reuse it. The `wrkspc_`-prefixed ID that inference and resource requests send in the `anthropic-workspace-id` header is also the resource segment of the workspace's ARN:

```text
arn:aws:aws-external-anthropic:{region}:{account-id}:workspace/{workspace-id}
```

If your header value is `wrkspc_01AbCdEf23GhIj` and the workspace is in `us-west-2` under account `123456789012`, the ARN is:

```text
arn:aws:aws-external-anthropic:us-west-2:123456789012:workspace/wrkspc_01AbCdEf23GhIj
```

Workspaces are the primary IAM resource for Claude Platform on AWS, and this ARN is what your AWS IAM policies reference to grant or deny access to a specific one.